**Doesn't Claude Code's stream only cover the first level of subagents? I assumed nested ones stay invisible.**

They can be visible. When you enable `--forward-subagent-text` or `CLAUDE_CODE_FORWARD_SUBAGENT_TEXT`, Claude Code forwards messages from subagents at every nesting depth into the `stream-json` output of `claude -p`. This applies whether a subagent was spawned with the Agent tool or started as a forked skill, meaning a skill that runs in a subagent.

Each nested subagent's messages carry, in `parent_tool_use_id`, the ID of the Agent or Skill tool call that started it. Follow those IDs to rebuild the full nesting tree. Messages of subagents that a forked skill spawns, and of forked skills started inside a subagent or another forked skill, need Claude Code v2.1.275 or later.